**Drawing the boundary of a preserved-thinking migration on a whiteboard**

On Claude models with preserved thinking, such as Claude Fable 5.2 or Claude Opus 5.5, the `signature` on each `thinking` block records the `system` prompt, the `tools` and the messages that came before it. The API compares that record with what is sent when the block is replayed. Before editing code, a team can sketch its migration in four passes.

*Pass one: cross out managed conversations.* Any box where Claude Code, claude.ai or Claude Managed Agents holds the history needs no work. A box built on the Claude Agent SDK is crossed out only if the SDK manages the history and the system prompt handed to it never varies.

*Pass two: draw every arrow into `system`, `tools` and `messages`.* The request builder is one arrow. Others come from compaction or truncation, injected reminders or context, media handling, code that reloads a stored conversation and re-renders it, restarts and deploys, plugins or MCP servers connecting, sub-agent transcripts, and switching models mid-conversation.

*Pass three: circle each traffic class.* A chat interface and a background agent loop get separate circles even when they share an API key, because they are different harnesses. Each circle receives its own break profile, its own fixes and its own validation.

*Pass four: label each circle with platform and model.* The platform is the Claude API, Claude Platform on AWS, Amazon Bedrock, Google Cloud Vertex AI or Microsoft Foundry. Platforms that offer the relevant betas use identical names but accept them differently, so read each platform's own documentation. A circle whose model lacks preserved thinking never runs the check.